A lab that runs its own high-performance computing (HPC) cluster can have large analysis jobs submitted to it over SSH, and a researcher with a Modal account can have jobs sent there instead. These are the two destinations Anthropic listed for Claude Science, its app for research work, when announcing the beta on June 30, 2026.